**The `<chunked_summaries>` tag in a meta-summarization prompt**

`<chunked_summaries>` tags enclose the joined per-chunk summaries in the final prompt of a Python meta-summarization example for the Claude API, where chunk summaries are merged into one. The prompt restates the details to extract and requests bullets under an XML header per section, "Not specified" for anything unstated, and no preamble. The call's system prompt reads "You are a legal expert that summarizes notes on one document."

```python
final_summary_prompt = f"""

You are looking at the chunked summaries of multiple documents that are all related.
Combine the following summaries of the document from different truthful sources into a coherent overall summary:

<chunked_summaries>
{"".join(chunk_summaries)}
</chunked_summaries>

Focus on these key aspects:
{details_to_extract_str}

Provide the summary in bullet points nested within the XML header for each section. For example:

<parties involved>
- Sublessor: [Name]
// Add more details as needed
</parties involved>

If any information is not explicitly stated in the document, note it as "Not specified". Do not preamble.
"""
```